**Q: After Claude cancels a background job, does it hand back anything I can log? I'm using the TypeScript Agent SDK.**

It does. The tool that stops a background task is `TaskStop`, and it returns a `TaskStopOutput` as confirmation after stopping the task. Three string fields are always there: `message`, `task_id` and `task_type`. The fourth field, `command`, is optional, so your logging code should cope with it being absent. The ID and type fields use snake_case names, which means `task_id` here and not `taskId`.

```typescript
type TaskStopOutput = {
  message: string;
  task_id: string;
  task_type: string;
  command?: string;
};
```